**Checking that the bundled GitHub server works before saving**

Before committing a GitHub setup, an admin of Claude Desktop on third-party inference can verify that the built-in server launches and reports its tools. The button for this is **Test this connection**, in the GitHub form of the in-app configuration window, reached through **Connectors**, **Add server**, then **GitHub** under **Built-in servers**. The form takes a client ID (when an app was registered), a GitHub Enterprise Server URL, toolsets and a read-only setting, and **Save Changes** stores the result. OAuth scopes are absent from the form, so a custom `scope` needs exported JSON or device management.